**`ANTHROPIC_GOOGLE_CLOUD_PROJECT`**

`ANTHROPIC_GOOGLE_CLOUD_PROJECT` is the first environment variable that the beta SDK client for Claude Models on Google Cloud (Anthropic managed) reads for the project ID, when no project was passed at client creation. If it is unset, the client tries `GOOGLE_CLOUD_PROJECT`. With neither variable present, it falls back to the project that Application Default Credentials (ADC) reports, which works only when the credential type carries a project.

```bash
export ANTHROPIC_GOOGLE_CLOUD_PROJECT="my-project-id"
```